To keep spending flat, a developer behind a car-wash loyalty app picks whichever model finishes a coding task in the fewest tokens. By that home-made rule Claude Sonnet 4.6 beats Claude Sonnet 5, so the maintenance agent stays on the older model. The rule counts volume and ignores price. In Anthropic's upgrade measurements on SWE-bench Pro (a 478-problem coding subset, each model at its shipped defaults), Claude Sonnet 5 did use more tokens per task than Claude Sonnet 4.6. It still saved money, because its lower per-token price more than offset the extra tokens. A better selection rule on Claude Platform is cost per completed task: run both models on a sample of the app's real tasks, price each model's tokens at its own rates, and divide by the number of tasks solved.